**The cookbook's CI agent calls itself read-only. I assume the SDK options lock it out of creating issues and PRs?**

The read-only scope is set in the prompt, not in those options. In the Claude Cookbook observability agent notebook (September 12, 2025, Python Claude Agent SDK), the CI analysis prompt ends with: "Do not create issues or PRs - this is a read-only analysis."

The tool settings in `ClaudeAgentOptions` are:

```python
allowed_tools=["mcp__github"],
disallowed_tools=["Bash", "Agent", "WebSearch", "WebFetch"],
```

`allowed_tools` names the GitHub MCP (Model Context Protocol) server and only controls permission prompting. `disallowed_tools`, the option that actually restricts tools, lists four entries, and none of them is a GitHub tool. That server offers over 100 tools, including ones for managing issues and pull requests.